**Q: I've only ever used a Claude Code hook to auto-format files after edits. What else do people do with them?**

Three uses go beyond formatting, each tied to a different hook event.

- **Guarding tool calls with PreToolUse.** It fires before a tool call, so it can deny the call or rewrite it, for example by replacing an `sk_live_` key in a Bash command with `REDACTED`.
- **Gating the end of a turn with Stop.** It fires when Claude wants to finish, and exiting with code 2 tells Claude that it isn't done yet. Exit code 1 does not block.
- **Preserving state across a compaction with SessionStart.** With the `compact` matcher, the hook runs right after compaction and its output returns to context. Printing `git status --short` restores the list of uncommitted changes.